A Skill author working on Windows might type `scripts\fill_form.py` out of habit, or rely on a package without ever mentioning it. Both slips should be caught before an Agent Skill for Claude is shared. Every required package belongs in the instructions, and the author should verify that it is available in the code execution environment where the Skill runs. As for the path, it should read `scripts/fill_form.py`, following the rule of no Windows-style paths and all forward slashes.